Removing a file that was uploaded for use as a Claude Managed Agents session resource is handled by the Files API. The path is `/v1/files/{id}`, the same one used for reading metadata, and the HTTP method makes the difference: `GET` reads the metadata and `DELETE` removes the file. In the SDK's beta namespace, the removal is `client.beta.files.delete(id)`.